**Q: I coach reading teachers, so I'm curious what the ELA rubrics in Anthropic's k12-teacher-skills evals are based on. What do they check for?**

The English language arts (ELA) rubrics in the k12-teacher-skills repository are grounded in the science of reading. They also look for any unsupported practices that should be removed from lessons. This is the ELA branch of a broader commitment in the Pedagogy criteria to discipline-specific instructional models, under which math, science and social studies each have their own emphasis. For lesson plans, the ELA criteria are in `ela.csv` and extend the core set, so a 7th grade ELA lesson would be scored against `shared.csv` plus `ela.csv`.